A subtitle-translation service aborted a bulk Claude job, and its worker has been spinning ever since. The code waits for the job's status to read "canceled" before it cleans up.

A canceled batch doesn't finish with that status. In the Message Batches API, `processing_status` is `canceling` right after the cancel call and then becomes `ended`, just as for a batch that completes normally. The ordinary Python polling loop detects both outcomes:

```python
import time

while True:
    message_batch = client.messages.batches.retrieve(MESSAGE_BATCH_ID)
    if message_batch.processing_status == "ended":
        break
    time.sleep(60)
```

The word `canceled` belongs to individual results: it marks a request that was stopped before it could be sent to the model, and such requests aren't billed. The ended batch might also hold partial results, so translations processed before the cancellation can be collected and matched to their files by `custom_id`.